Exit code 2 from a Claude Code hook (a user-defined command run at a lifecycle event) blocks the action, and the script writes its reason to stderr. Where that reason goes depends on the event: Claude may receive it as feedback so it can adjust, the user may see it, or no message may appear, as with `ConfigChange` and `Elicitation`. Certain events can't be blocked. For `SessionStart` and others, exit 2 shows stderr to the user and execution continues.